**Reviewing a teammate's migration plan. It only says "replace the client, deploy." What's missing?**

The checks on either side of the code change are missing. A move from Claude Models on Google Cloud (Anthropic managed) to Claude Models on Google Cloud (Google managed) opens by confirming that the project and the identity making the calls meet the access requirements. The SDK package install and the client swap come next.

After that, the plan should check model IDs and verify that none of the features your code uses is on the Google managed offering's unsupported list. It closes with a test request to confirm the setup, then a run of your own code. Before production traffic moves, read about the rate limits, which Google Cloud manages.